During a pilot at an insurance firm, an administrator named Halima gets a screenshot from a developer. He signed in to the organization from Claude Code, yet the terminal added this line:

```text
The organization's settings won't apply on this computer
```

The message means that the computer has its own Claude Code managed settings, so it ignores what Halima configured in the Enterprise Admin Console. Managed settings on a computer can be a `managed-settings.json` file and its drop-in files, an MDM profile, or a registry policy for Claude Code. A single leftover setting is enough for the computer to keep ignoring the console.

One fix is to remove all of those from the computer while leaving the Claude Desktop configuration profile in place. The developer's own Claude login or API key can also stop working until the removal is finished or he runs `claude auth logout`.